Installing Python 3 solves the case where a machine has no `python3`. Where an older `python3` comes first on `PATH`, the remedy is to place version 3.9 or later ahead of it. Either change is followed by one more step: starting a new Claude Code session. Together these steps clear the Python warning that the Claude Security plugin shows when its `/claude-security` menu opens without a suitable interpreter available.